**Decision Guide: Which Anthropic Privacy Center Article Fits Your Situation?**

This guide is for Claude Free, Pro and Max users. Every article named here sits in the Consumers collection of the Anthropic Privacy Center at privacy.claude.com. Start from the kind of situation you are in.

**Are you acting on your own chats or account?**
- A chat can be shared, and it can also be unshared; choose "Share and unshare chats."
- Renaming or removing one conversation calls for "How can I delete or rename a conversation?"
- Obtaining your data is the subject of "Export your Claude data."
- To remove the whole account, go to "Deleting Claude accounts."
- Whether Anthropic can delete what you sent is covered by "Can you delete data sent via Claude?"

**Are you asking what Claude collects or uses?**
- Dictation is available in the Claude mobile apps, and one article describes the personal data collected when you use it.
- "Does Claude use my location?" handles location.

**Did a response fail with an error?**
- If the message says "Output blocked by content filtering policy," the collection has an article on why you are receiving it.

**Is it a legal or rights question?**
- Suspected copyright infringement by a user has an article on how to report it.
- Government requests for user information are addressed in an article on Anthropic's policy for handling them.
- Privacy rights requests about Anthropic's training data have a dedicated article, distinct from those on exporting data or deleting an account.